An intern named Yusuf is wiring a Python client to a Model Context Protocol (MCP) server. He wants to tell the server's formatting template which document to work on, and he is about to label the value "document" because that name seems natural.

The label is not his to choose. The template is an MCP prompt, a set of user and assistant messages produced by a function on the server. When a client calls `get_prompt`, the server passes the arguments dictionary to that function as keyword arguments, so the dictionary should contain the keys the function expects. Suppose the server's "format" prompt is defined with this signature:

```python
def format_document(doc_id: str):
```

Yusuf's key should then be `doc_id`:

```python
result = await self.session().get_prompt("format", {"doc_id": "plan.md"})
```

Here `self.session()` returns the client's session with the server. This passing of keyword arguments is what lets dynamic content be inserted into the prompt template.